**Does Anthropic run Claude Code's security reviews on its own code?**

Anthropic said that it does. In its August 6, 2025 announcement of automated security reviews, which covered the `/security-review` command and a GitHub action for pull requests, the company stated that it was using these features to help secure the code its team ships to production, including Claude Code itself. Anthropic also reported that, since it set up the GitHub action, the action had already caught security vulnerabilities in Anthropic's own code and prevented them from being shipped.